**Q: We're putting together a pilot group for Claude Cowork. My plan was one enthusiast for the whole company to spread the word later. Enough?**

Plan for more people, spread across the organization. An enterprise Claude Cowork rollout should identify 2–3 internal champions per department and include them in the pilot group. Champions are the people who drive peer adoption once the technical setup is finished. Although their main work comes after setup, pick them at the beginning, when you assemble the rollout team. They belong on that team alongside the Primary Owner, connector owners, and other admins, and later steps stall if the team isn't looped in early.